**Viewing gateway spend without a cap**

A developer whom no cap applies to can still track what they have spent through a Claude apps gateway, broken out by day, week, and month, as in "$13.06 today · $80.76 this week · $272.06 this month". The figures are estimates. Three conditions must hold: the gateway is configured with an `admin:` block, the gateway server runs v2.1.319 or later, and the developer's Claude Code is also v2.1.319 or later. The numbers appear in `/usage` under **Spend (UTC)**.